Mei-Lin builds the touchscreen interface for a small commercial coffee roaster. She writes it in Slint and uses Claude while coding. She wanted to know whether anything existed to make Claude more useful for that kind of interface work.

The Claude marketplace on claude.com lists a plugin called Slint AI Plugins. Its listing describes it in one line: "Enhances Claude's ability to work with, debug, and build Slint GUI applications." GUI stands for graphical user interface, so the description matches her roaster screens directly. The wording names three activities: working with Slint applications, debugging them, and building them.

To use it, Mei-Lin opens the Slint AI Plugins page in the Claude marketplace and selects the "Add to Claude" link, which opens in a new tab.